One text argument carries everything in a pool-cleaning company's first Claude integration: date, technician emails and repeat pattern, joined with semicolons and split apart afterward.

Tools on the Claude API are not limited to a flat string. A tool's `input_schema`, which describes the arguments Claude should pass, accepts JSON Schema keywords for each kind of data. Strings can carry `"format": "date-time"` or `"format": "email"`. Lists use `"type": "array"` with `items`. Related values group under a nested `"type": "object"` with its own `properties`. An `enum` fixes the choices, and `"minimum"` sets a floor for an integer.

These Python entries go under the schema's `properties`:

```python
properties = {
    "start": {"type": "string", "format": "date-time"},
    "attendees": {
        "type": "array",
        "items": {"type": "string", "format": "email"},
    },
    "recurrence": {
        "type": "object",
        "properties": {
            "frequency": {"enum": ["daily", "weekly", "monthly"]},
            "count": {"type": "integer", "minimum": 1},
        },
    },
}
```